Farid leads a platform team whose developers build agents that call outside tools. He tracks where each team keeps those tools' credentials in a wiki table, and the table is always out of date.

On the Claude API platform, such credentials live in vaults: workspace-scoped containers that store the credentials agents use to access external tools. The Compliance API activity feed records each new vault as a `platform_vault_created` activity, so Farid can draw on the feed instead of asking around:

```http
GET /v1/compliance/activities?activity_types[]=platform_vault_created
```

Every such activity includes `vault_id`, the vault that was created (for example "vlt_01HX..."), along with the `actor`. The `workspace_id` field is optional and can be null, so his script needs a fallback column for entries without one. For a current inventory he would also read `platform_vault_archived` and `platform_vault_deleted` activities.